**Q: Claude Desktop refuses the host key, yet ssh in my terminal goes straight to a password prompt with no complaint. Doesn't that prove the key is good?**

It doesn't, so don't enter a password. When `ssh` logs in or asks for a password without a question about the key, check the keys that it already trusts. Rerun the same `ssh` command with `-v -S none` added, again without entering a password.

In the output, a `Server host key:` line shows a fingerprint, and the next `Host '<name>' is known` line names the machine it belongs to. Compare each fingerprint with that machine's own. If a jump host has no `Server host key:` line, check it separately and compare its fingerprint the same way:

```bash
ssh -v -S none <jump host>
```